Pausing a rule without losing it takes one frontmatter change: set `enabled: false`. Getting rid of it for good means deleting its `.local.md` file. If the rule only needs tuning, open that same file, revise the regex pattern or the message, and try it straight away, because the edit applies on the next tool use. These are the refining and disabling steps that the writing-hookify-rules skill gives for the hookify plugin in anthropics/claude-plugins-official.